**Telling Claude the screen size, and getting an error back**

Moving a radio station's playlist-editing bot to Claude Opus 5.5, a developer changed only the `type` string and kept the monitor dimensions. The Claude API answered with an `invalid_request_error`. This entry fails:

```json
{
  "type": "computer_toolset_20260801",
  "name": "computer",
  "display_width_px": 1280,
  "display_height_px": 800,
  "enable_zoom": true
}
```

The computer use toolset refuses five parameters that belonged to earlier tool versions, and any one of them is enough to fail the request. `name` is out because the toolset version fixes its members' names. `display_width_px`, `display_height_px` and `display_number` are out because coordinates always refer to the pixels of the screenshots that the application returns. `enable_zoom` is out because `zoom` is now a member tool, on by default and controlled through `configs`. The working entry is just:

```json
{ "type": "computer_toolset_20260801" }
```